Lena manages access for a research lab and is puzzled by a membership record. A service account that nobody has assigned anywhere appears to belong to the default workspace, and she adds "delete this" to her cleanup list.

The record is expected, and she cannot delete it. In the Claude API, every service account has an implicit default-workspace membership when no explicit membership exists. The `ServiceAccountWorkspaceMember` object marks it with `implicit: true`; the field is a boolean or null. An implicit membership has the role `workspace_user` and cannot be removed.

Lena strikes the item from her list and makes her cleanup script skip records where `implicit` is true. To place the account in a workspace with a role she chooses, she calls `POST /v1/organizations/service_accounts/{service_account_id}/workspaces` with an `org:admin` OAuth access token.